No HIPAA eligibility, and no zero data retention (ZDR) eligibility outside of self-hosted Managed Agents under Legacy ZDR: those are the data handling terms when a Claude Managed Agents session executes tools on your own infrastructure through a self-hosted sandbox (beta). The terms apply to three API paths, one each for agents, sessions, and environments:

```text
/v1/agents
/v1/sessions
/v1/environments
```